"Remove one install" applies when two clusters or first hosts each use one of a Claude Enterprise MCP tunnel's two certificate authorities (CAs), the tunnel's limit. Remove the install whose CA expired or expires first, after removing any hosts that you added to it. If the other CA needs no replacement, add the install again and stop there. Otherwise, add it only after the replacement procedure's last step, because a new CA takes the room that the procedure needs.